**What does Otter actually do with meetings, and is it all running on Claude?**

Otter is an AI Meeting Assistant, and Claude is only one part of what powers it. According to Anthropic's Claude Platform case study on the company, Otter combines Claude with its own proprietary AI models. Together these models let Otter handle three jobs automatically: summarizing what was discussed, identifying the action items that came out of the conversation, and extracting insights from the meeting. So if you pictured a product built on a single model, the more accurate picture is a combination of Anthropic's Claude and models that belong to Otter itself.